**Matching a compliance event to a live init script**

The text of an Anthropic-hosted environment's init script (Claude Code's setup script) is never stored in Claude Compliance API activities. An auditor can still match an event from `GET /v1/compliance/activities` to the live script by computing the SHA-256 of the script's UTF-8 bytes in lowercase hex and comparing it with the recorded digest. With no script set, the digest is that of the empty string and the size is 0. The `anthropic_cloud` config holds the size in `init_script_size_bytes` and the digest in `init_script_sha256`; records predating these fields may lack them.